# Troubleshooting the Claude Tag GitLab connector

These entries cover problems that can appear after an admin has added a GitLab personal access token as a Claude Tag connector.

**Claude cannot clone a private GitLab project or push a branch.**
This is expected behavior. The connector authenticates requests to the GitLab API only, and git operations are not covered. Over HTTPS, a clone of a private project fails, and so does a push to any project, regardless of the connector. Claude can still read repository contents through the API. If the repository has to be cloned into the session workspace, connect it through GitHub instead.

**Claude lists issues but cannot create one, comment, or act on a pipeline.**
Check the token's scope. A token with `read_api` is read-only and is meant for a setup where Claude browses and answers questions without ever writing. Creating and updating issues, posting comments, and acting on pipelines all require the `api` scope, which grants read and write. The GitLab role of Claude's account also determines which calls succeed.

**A second GitLab token was added, but no channel uses it.**
Only the first GitLab token added from the **Claude's connectors** tab turns on in every workspace and channel at the moment it is saved. Any later token begins off everywhere. Open GitLab's page in the Claude Tag settings and pick its places under **Assign access**.

**GitLab is available in channels nobody selected.**
That is the same rule seen from the other side: the first token applies everywhere on save. To use GitLab in only some channels, restrict it on GitLab's page.